**`~/Claude/` and `~/.claude/` on devices with both Claude Desktop modes**

`~/Claude/` and `~/.claude/` are not exclusive to Claude Desktop on third-party (3P). When the same device also runs standard Claude Desktop, both folders contain that mode's files too. Deleting either folder as part of a 3P reset therefore removes the standard Claude Desktop files stored inside it, along with the 3P data.